**Q: Our team is thinking about hooking our HR system up to Anthropic's HR plugin. What would that change when we draft an offer?**

With an HRIS (human resources information system) connector in place, the plugin's `/draft-offer` skill tells Claude to do three extra things: pull comp band data, meaning the pay range, for the level and role; verify headcount approval; and auto-populate the benefits details. The skill refers to this connector by the placeholder `~~HRIS`, and points to the plugin's CONNECTORS.md file for unfamiliar placeholders or for checking which tools are connected. These steps apply only when the HRIS is connected. Without it, the command still works standalone from the context and details you provide. The plugin is `human-resources` in Anthropic's `anthropics/knowledge-work-plugins` repository.